`checkly` is one of the two skills in the Checkly plugin on the Claude marketplace. According to the plugin's listing, the skill's job is to "Set up, create, test and manage monitoring checks using the Checkly CLI." The Checkly CLI, Checkly's command-line interface, is the tool through which the skill carries out all four of those tasks.